This allowlist `mcp_toolset` exposes `search_events` and `create_event` and nothing else from a calendar server connected over the Model Context Protocol (MCP):

```json
{
  "type": "mcp_toolset",
  "mcp_server_name": "google-calendar-mcp",
  "default_config": {"enabled": false},
  "configs": {
    "search_events": {"enabled": true},
    "create_event": {"enabled": true}
  }
}
```

It goes in the `tools` array of a Claude Messages API request that uses the beta MCP connector. The `default_config` object disables the full set, and the two `configs` entries override that default for the tools they name.